**Design note: what goes into a classification prompt for Claude**

This note describes the prompt design in the Claude Cookbook guide "Classification with Claude" (May 19, 2024), a Python project that labels insurance support tickets with `claude-haiku-5-5`.

**Template.** A prompt template defines the structure and format of every classification prompt. It brings three ingredients together: the user query (the ticket to be labeled), the class definitions, and relevant examples drawn from a vector database.

**Classes.** The label set has 10 members:

- Billing Inquiries
- Policy Administration
- Claims Assistance
- Coverage Explanations
- Quotes and Proposals
- Account Management
- Billing Disputes
- Claims Disputes
- Policy Comparisons
- General Inquiries

**Definitions.** Each class name comes with a short list of the questions, requests, complaints or inquiries that belong to it. The lists separate categories whose names look alike. Questions about invoices, charges, fees and premiums are Billing Inquiries, whereas complaints about unexpected or incorrect charges, and requests for refunds, are Billing Disputes. General Inquiries takes the tickets that don't fit neatly into any other category.

**Examples.** The third ingredient comes from retrieval-augmented generation (RAG). The labeled training data is stored as embeddings in a vector database, which supports similarity search. When a query arrives, that search finds the training examples most relevant to it, and the template places them in the prompt. The guide's rationale is that these examples give the model additional context and improve the accuracy of its classifications.

The class definitions are written once for the whole problem, while the query and the retrieved examples vary with each ticket.